**Our bootstrap server returns a Bedrock base URL on a different domain, and Claude Desktop acts like it never received it. Why?**

The app most likely dropped it. In Claude Desktop on 3P, `inferenceBedrockBaseUrl` is origin-pinned: a URL delivered by a bootstrap server must share the origin of `bootstrapUrl`, and Claude Desktop discards one that doesn't.

There are two ways around the limit. It is lifted when `bootstrapOidc` is set. It also doesn't apply to a value set in an MDM profile, the local configuration file or the Enterprise Admin Console.

Separately, this key is consent-required, so a bootstrap-delivered value can also be waiting on the user's approval.